A developer builds an overnight report generator for warehouses. A customer connects its account in the afternoon, the server stores the token it receives, and by the time the midnight job starts the token has expired.

This is expected under Linked billing, the beta feature that lets customers pay for Claude API usage through their own Claude organization. Each connection hands the app an access token for that connection's customer. The token can bill that customer alone, and it expires within 1 hour.

To keep using customer tokens for later jobs, the developer needs a refresh token, which obtains new access tokens without asking the customer again. Getting one means turning on **Offline access** on the OAuth app's **Permissions** tab and asking for `billing:attribution offline_access` when the customer approves.